**Q: What's the one check I can trust to tell whether Opus 4.8 answered instead of Claude Fable 5?**

Inspect `response.usage.iterations`, the per-model usage record that server-side fallback returns (beta header `server-side-fallback-2026-06-01`, on the Claude API and Claude Platform on AWS). If any entry has `type` equal to `"fallback_message"`, a fallback model served the turn. In the Anthropic Python SDK:

```python
def served_by_fallback(response):
    iters = getattr(response.usage, "iterations", None) or []
    return any(
        (i.get("type") if isinstance(i, dict) else getattr(i, "type", None))
        == "fallback_message"
        for i in iters
    )
```

This beats searching `content` for a `{"type": "fallback"}` block because it also catches sticky-served turns. Those are turns sent directly to the fallback model after an earlier turn in the conversation fell back, and they carry no fallback block.